**I'm building a crop-and-magnify tool for Claude. How do I make sure the coordinates Claude sends line up with the image I have in memory?**

Resize the image yourself before sending it. The Claude Cookbook's Python notebook "Giving Claude a zoom tool for reading fine image detail" pre-resizes images with `resized_size()`, the reference implementation from Anthropic's public docs, so the pixel coordinates Claude emits map 1:1 onto the image you hold. This matters because images over a model's limits are automatically scaled down before Claude sees them, and Claude's coordinates are pixel positions in the image it saw. High-resolution-tier models such as `claude-fable-5` and `claude-sonnet-5` allow 2576 pixels per side and 4784 visual tokens, where one visual token covers a 28×28-pixel patch.